**The field is called `subject_prefix`, so I figured it must end in a wildcard. What goes there if only my `inference-worker` account should reach the Claude API?**

It doesn't need a wildcard, and for this case you should leave it off. In a Kubernetes federation rule for Workload Identity Federation (WIF), which controls which pod tokens Anthropic exchanges for access tokens, the trailing `*` is what turns the value into a prefix match. To pin the rule to one namespace and one service account, give the full `system:serviceaccount:<namespace>:<name>` value with no `*`. For `inference-worker` in the `inference` namespace:

```json
"match": {
  "subject_prefix": "system:serviceaccount:inference:inference-worker",
  "audience": "https://api.anthropic.com"
}
```

Use `system:serviceaccount:inference:*` only if every service account in that namespace should map to the same Anthropic service account.